**Q: Our contact at a prospect is an engineer with a Claude login. Is that enough for them to connect their company to our app with Linked billing?**

A login alone isn't enough. Linked billing (part of the Claude Platform OAuth beta) lets a customer's Claude organization pay for your app's usage, and the person approving must have the Admin or Billing role in the organization being linked. Ask your contact which role they hold there.

If they hold neither role in any Claude organization that's eligible to link, the approval page on `auth.claude.com` offers them no organization, and going back to your app gives it an `access_denied` error. In that case the approval has to come from a colleague who is an Admin or Billing member of the organization.